# How to cancel a tool runner in the Anthropic TypeScript SDK

A tool runner is the loop that `anthropic.beta.messages.toolRunner()` creates: it calls Claude, runs the tools that Claude requests, and continues the conversation. The object it returns, a `BetaToolRunner`, can be cancelled with an `AbortSignal`.

**Step 1: hand the runner a signal.** Create an `AbortController` and put its signal in the second argument of `toolRunner()`, apart from the message params.

**Step 2: use the signal in your tools.** The runner gives the signal to its API calls and also to each tool's `run` method, where it arrives on the second argument, a `BetaToolRunContext`.

**Step 3: abort.** Call `controller.abort()` when the work should stop.

```ts
import { betaZodTool } from '@anthropic-ai/sdk/helpers/beta/zod';
import { z } from 'zod/v4';

const controller = new AbortController();

const runner = anthropic.beta.messages.toolRunner(
  {
    model: 'claude-sonnet-5-6',
    max_tokens: 1000,
    messages: [{ role: 'user', content: 'Do a long task' }],
    tools: [
      betaZodTool({
        name: 'long_task',
        inputSchema: z.object({ query: z.string() }),
        description: 'A long-running task',
        run: async (input, context) => {
          context?.signal?.throwIfAborted();
          const result = await fetch(url, { signal: context?.signal });
          return result.text();
        },
      }),
    ],
  },
  { signal: controller.signal },
);

setTimeout(() => controller.abort(), 5000);

const finalMessage = await runner;
```

Here `anthropic` is your client and `url` is the address the tool fetches. The two uses of the signal inside `run` cover two moments. `throwIfAborted()` raises an `AbortError` when cancellation came before `run()` was entered. Forwarding the signal to `fetch` covers an abort that arrives while the request is in flight.

When the controller doesn't exist yet at creation time, or you want to swap it for another, set the signal later:

```ts
runner.setRequestOptions({ signal: controller.signal });
```